**Getting the hash of a stored generated file**

For a hash of a file that the assistant made through tool use, the Claude Compliance API offers a lowercase hexadecimal MD5 of the file as stored. It is not guaranteed to be present: where no stored hash is available, the value is null, and client code should handle that case. Call `GET /v1/compliance/apps/chats/generated-files/{claude_gen_file_id}` and read the `md5` field to obtain it.